# The four building blocks of a Claude rollout

An organization that has deployed Claude builds its workflows from connectors, skills, plugins and scheduled tasks.

**Connectors** make data accessible to Claude. Each one gives Claude access to a tool that teams already use, such as Google Drive, Slack, Salesforce or GitHub.

**Skills** are instructions that tell Claude how to do a specific task. A skill can cover a simple task or a workflow with many steps.

**Plugins** package skills and connectors into an installable bundle. A plugin is distributed to specific teams or to the whole organization.

**Scheduled tasks** are saved prompts that Claude runs hourly, daily, weekly, on weekdays or on demand. Daily reports, weekly digests and recurring data pulls are typical uses. A scheduled task has access to everything a regular task has: connected tools, skills and installed plugins. Files on the user's computer are available to it only while the Claude desktop app is open.

## One request, three components

A finance team member asks Claude to reconcile the December cash account. Because the Finance plugin is installed, Claude loads the reconciliation skill, which holds step-by-step instructions for matching the general ledger (GL) to the bank. The data-warehouse connector retrieves the trial balance and the transactions. Claude then runs the comparison, flags discrepancies and writes the workpaper back. The connector feeds Claude the data, the skill directs the work, and the plugin delivers both.

## A difference in how they are governed

An organization's governance posture is its stance on how freely skills and plugins move between people and teams. That posture does not currently control connector access. Connectors are switched on or off for the whole organization, and on Enterprise plans they are also scoped per group through custom roles.